**Q: I want to create a temp table in one Redshift Data API call and query it in the next one. How do I keep that state around between calls?**

Open a reusable session. In the Amazon Redshift Data API's `ExecuteStatement` action, the `SessionKeepAliveSeconds` field accepts a value from 0 to 86400 and opens such a session, as described in the redshift-api skill of Anthropic's claude-tag-plugins repository. The response includes a `SessionId`. Pass that `SessionId` on later calls and they run in the same session, reusing temp tables, `SET` state and the like. On the first call, include:

```json
"SessionKeepAliveSeconds": 300
```

On the calls that follow, send the returned value:

```json
"SessionId": "..."
```